**Q: No token counts on `anthropic.messages.tool_runner`. Did I misconfigure something?**

Nothing is misconfigured. The Anthropic SDK emits this OpenTelemetry span for the Messages tool runner's loop, and it carries no usage attributes at all. Token usage lives on its children: each request in the loop has its own `anthropic.messages.create` span beneath the runner span, and those are where you read the usage. A query that looks for token counts on the runner span itself will come back empty, so select the `anthropic.messages.create` spans whose parent is the runner span to see what the loop consumed.